**Splitting a usage dashboard by plan and provider**

Wen maintains the observability dashboards for an engineering organization. The telemetry from Claude Code arrives in one stream, and he wants to tell apart usage on different plans, seat types and providers. His workaround is a hand-kept lookup table that goes stale whenever someone changes seats.

Claude Code 2.1.317 (November 3, 2026) added four attributes to its OTel (OpenTelemetry) output:

```
anthropic.plan
anthropic.seat_type
anthropic.provider
anthropic.custom_base_url
```

They were added to all three kinds of OTel data: metrics, events and spans. Wen can group or filter his charts on `anthropic.plan`, `anthropic.seat_type` and `anthropic.provider` directly, and `anthropic.custom_base_url` is there as well. Since the attributes arrived in 2.1.317, he has developers run `claude --version` when a machine's data lacks them.